**Q: My Claude agent has to be able to go back over every tool result and every decision it made during a run. Will automatic history summarization in the Python SDK keep all that?**

No. SDK-based context compaction, set with the `compaction_control` parameter in the Claude Agent Python SDK, clears the conversation history and continues from a summary alone, and summaries inherently lose information. In the customer service example from the November 24, 2025 Claude Cookbook tutorial, ticket IDs, priorities and outcomes were retained, while full knowledge base text, complete drafted responses and detailed classification reasoning were lost. For that reason the tutorial says to avoid compaction for tasks requiring full audit trails, which need access to all previous details. Its guidance covers the SDK-based feature; for Opus 4.6 it recommends server-side compaction.